Subtle document analysis differs from fact-finding in that the hard judgment has to be applied to the original text. If a cheap model reads that text first and passes along only a summary, the decisive detail can vanish on the way to the frontier model. Tasks of this kind are therefore badly served by the Managed Agents orchestrator pattern, where a frontier planner relies on inexpensive workers for all the reading.